**Giving a lead agent both lifecycle control and messaging**

A lead that spawns helpers on demand needs two kinds of abilities: it must create, inspect and cancel subagents, and it must exchange messages with them through `send_message` and `wait_for_message`. The June 8, 2026 Claude Cookbook recipe on async multi-agent orchestration (Python SDK plus asyncio) covers both by unpacking two lists into one argument:

```python
tools=[*SUBAGENT_TOOLS, *BASE_TOOLS]
```

That argument goes to the recipe's own `run_agent` function, along with `hub`, the agent name `"lead"`, `system="You are the lead."`, a `first_user_turn` describing the job, and an `extra_dispatch` dictionary holding the Python handlers for the subagent tools.